When every request to Claude Platform on AWS returns `"Outbound web identity federation is disabled for your account"`, a one-time account step was missed. No other setup mistake on the platform occurs as often. The AWS account ships with this STS capability off, and calls keep failing the same way until it is on. The missing step is enabling outbound web identity federation with the AWS CLI command `aws iam enable-outbound-web-identity-federation`.